A freelance designer pays for a Claude Max plan and chats with Claude daily. He wants to write a small weekend script that calls the Claude API to draft captions for his portfolio, but he has put it off because he assumed his subscription covers none of that usage.

As of October 7, 2026, Claude Max, Ultra, and Team plans include monthly API credits. His Max plan is one of the three plans covered, so he has credits to put toward the caption script. A studio on a Team plan or a subscriber on Ultra is covered as well.

The credits are something a subscriber claims, so that is his first step. Anthropic's page titled "API credits for Max, Ultra, and Team plans" explains how to claim them.